**Q: Any memory savings in Claude Code around versions 2.1.203 to 2.1.205? Numbers, please.**

Two releases in that range gave figures.

Claude Code 2.1.205 cut the auto-updater's peak memory usage by roughly 400 MB. Binary downloads for auto-update now stream to disk instead of being buffered in memory. That figure applies to the updater's peak usage.

Claude Code 2.1.203 reduced the binary size by about 7 MB and startup memory by about 7 MB. It did so by loading a large bundled dependency lazily instead of inlining it.